**What does "inference credential" mean concretely? Is it always an Anthropic key?**

Not always. On a self-hosted Claude Managed Agents server, the inference credential is whatever authenticates the server's model calls to the inference provider you configured, so its form follows the provider. With the Claude API, which is the default provider, it can be a Claude API key. When model calls go to a cloud platform such as Amazon Bedrock, Claude Models on Google Cloud (Google managed), or Microsoft Foundry, it can be your cloud provider's credential. If you route calls through your own model gateway, it can be the token that the gateway accepts. The server holds this credential in each case, and your applications and workers don't need it.